**`allowManagedPermissionRulesOnly` (Claude Code)**

`allowManagedPermissionRulesOnly` is a Claude Code settings key that limits which permission rules from developers' settings apply. Permission rules are the entries that pre-approve, deny or require approval for specific Claude Code actions. The key is managed-only: it can be set solely in managed settings, the tier that administrators deploy above user and project settings, so it is a tool for administrators rather than for individual developers.